**Q: I'm not an admin, just a regular member on my company's Claude Enterprise plan. We got the new setup where chat and Cowork are one thing. Can I check how much of it I've been using?**

You can if you have a usage-based seat. What you're describing is the new unified Claude experience, in which every conversation starts as a chat and continues in a cloud sandbox when a task needs to run code or work with files. Members with usage-based seats see their own usage of it on their usage page, listed as Chat and Cowork unified. While you have access, your chats, cloud sessions, and use of the Cowork desktop app all count under that name.